**Q: Can requests in a Claude Message Batch set the effort level, and where does it go in Python? I'm doing simple sentiment labels.**

Yes. Effort is set through `output_config`, which belongs inside `MessageCreateParamsNonStreaming`, the Anthropic Python SDK type that holds each batch request's parameters. A one-word sentiment request on Claude Haiku 5.5 can use low effort:

```python
from anthropic.types.message_create_params import MessageCreateParamsNonStreaming
from anthropic.types.messages.batch_create_params import Request

request = Request(
    custom_id="classify-0",
    params=MessageCreateParamsNonStreaming(
        model="claude-haiku-5-5",
        max_tokens=1024,
        output_config={"effort": "low"},
        messages=[{
            "role": "user",
            "content": "Classify as positive/negative/neutral (one word): The product quality is excellent!"
        }]
    )
)
```

Notice that `output_config={"effort": "low"}` sits beside `model` and `messages` within `params`. It is paired here with `max_tokens=1024`, since Claude Haiku 5.5 thinks by default and that thinking counts toward the token limit.